**Q: First time making an MCPB bundle here. Do I have to write the manifest by hand, and can I check it before packaging?**

The MCPB command-line tool handles both. An MCPB bundle packages a local MCP server with its runtime, and its `manifest.json` tells the host how to launch the server. The build-mcpb skill in the mcp-server-dev plugin lists these commands:

```bash
# Interactive manifest creation (first time)
npx @anthropic-ai/mcpb init

# Validate manifest against schema, then pack
npx @anthropic-ai/mcpb validate
npx @anthropic-ai/mcpb pack
```

Run `init` the first time to create the manifest interactively. After that, `validate` checks the manifest against the schema, and `pack` builds the bundle.